**Worked example: planning a trial of Linked billing for a recipe site**

Maya runs a recipe website and wants to try Linked billing in Claude Platform OAuth. Her plan opens with a caveat: Claude Platform OAuth is a Beta Service, prerelease software that might not be suitable for production use. Its endpoints, parameters, and behavior can change during the beta, so she budgets time for rework.

*The button.* The Linked billing button shares its design with the Claude sign-in button. Her site has a dark theme, so she adds the `claude-button-dark` class beside `claude-button` on the element. She wants it larger, so she edits only the `font-size` line of the button's CSS and leaves the size inside the `font` line alone:

```css
/* in the .claude-button rule; the default is 0.875rem */
font-size: 1rem;
```

Every size except the border and the focus outline scales with that value.

*The app.* For Linked billing, a developer can add test users, publish the app, and change or delete it. Maya lists two colleagues as the test users she will add, and she puts publishing later in the plan. She also notes that changing the app and deleting it are both available steps, which matters if the trial goes badly. Anthropic describes these steps on the page "Test and publish your app."

*The customer's view.* Her site's pages aren't all that a customer encounters. People using a Linked billing app are shown an approval page. They also see spend caps and emails. Maya adds three headings to her help center draft, one for each, and plans to fill them in from Anthropic's page "What your customers see" before she publishes.